# Memo to engineering leads: scoping the Claude Sonnet 5.6 upgrade

**Why it is on the roadmap.** For well-scoped coding, agent, and enterprise workloads, Claude Sonnet 5.6 gives the best combination of speed and intelligence. Its Claude API model ID is `claude-sonnet-5-6`. Swapping the ID also changes the default effort, from `high` on Claude Sonnet 5.5 to `medium` on Claude Sonnet 5.6.

**What can break.** Nine changes can affect our Claude Sonnet 5.5 code, grouped here by owner.

- *Conversation handling:* thinking can't be disabled, responses can start with thinking blocks, and editing earlier turns returns an error by default.
- *Schemas:* structured outputs gain a new stop reason for rare mismatches, and most nonstandard schema keywords return an error.
- *Tools:* computer use requires the toolset, the advisor tool (beta) accepts fewer advisors, and some MCP server names return an error.
- *Batch:* extended batch output isn't available.

**For the integrations team.** With the MCP connector, Claude Sonnet 5.6 returns a 400 error for certain server names that Claude Sonnet 5.5 allows. A colon is enough to cause it, as in `localhost:8080`. Please list our server names and skip the short ones that contain only ASCII letters, digits, hyphens, and underscores. Test the remainder, and rename those that the API rejects.

**For the reporting team.** The nightly report batch sends the `output-300k-2026-03-24` beta header, which raises the output limit for batch requests on Claude Sonnet 5.5. On Claude Sonnet 5.6 that header has no effect. A request whose `max_tokens` (`maxTokens` in Java and PHP, `MaxTokens` in C# and Go) exceeds the standard limit returns an error, so the job's output must fit within the standard limit before it moves.